Dana, a data analyst, asked Claude Code to build an HTML dashboard of quarterly churn. She has been emailing the file to colleagues and wants a page they can simply open and click through.

The `Artifact` tool in Claude Code publishes an HTML file to claude.ai as an artifact, which is a private, interactive page. Using it requires a Pro, Max, Ultra, Team, or Enterprise plan and authentication through `/login`. Once the page is published, Dana can share it with a public link. On Team and Enterprise plans she can also share it inside her organization, and on those plans public sharing works only after an Owner enables it. Her company is on Team, so she shares the dashboard internally and would need an Owner to turn on public sharing before sending a public link to an outside consultant.